At a crowded trade show, an event coordinator named Rashid tries to talk through a schedule change with Claude on his phone. Exhibitors are chatting all around him, and Claude has trouble telling his voice from theirs. He has resorted to cupping a hand around the phone.

Claude's voice mode, a beta feature on all plans, has a setting for this: push-to-talk mode. Rashid holds a button while he speaks and releases it when he is done, which gives him more control over when Claude listens.

The default, hands-free mode, listens continuously and works best in quiet environments. Push-to-talk is the better choice on busy streets, in crowded rooms, when other people are talking nearby, or whenever Claude has trouble distinguishing the user's voice from background sounds.